Laptops of several sizes run a language school's attendance agent, which uses Claude Opus 4.6 through the `computer_20251124` computer use tool version (a beta header is required). A hard-coded "shrink to 70%" blurs small screens needlessly.

Models earlier than Claude Opus 4.7 accept 1,568 pixels on the long edge and about 1.15 megapixels. This Python helper picks the tighter constraint, and the `1.0` prevents upscaling. `capture_and_resize` and `perform_click` are the application's own routines.

```python
import math

def get_scale_factor(width, height):
    return min(1.0, 1568 / max(width, height),
               math.sqrt(1_150_000 / (width * height)))

screen_width, screen_height = 1680, 1050
scale = get_scale_factor(screen_width, screen_height)
screenshot = capture_and_resize(int(screen_width * scale),
                                int(screen_height * scale))

def execute_click(x, y):
    perform_click(x / scale, y / scale)
```

Capturing multiplies by the scale (about 0.807 here, giving 1356x847), and clicking divides by it. Claude Opus 4.7 and later models should be sized by visual tokens instead.